**`ccr_agent_updated` (Compliance API activity)**

`ccr_agent_updated` is the activity type that the Compliance API feed, `GET /v1/compliance/activities`, uses when a Claude Code agent's configuration was updated. Its `agent_id` field identifies the agent. Its optional `updated_fields` array lists the names of the configuration fields that the update included, such as "display_name", "system_prompt_addendum" or "guest_policy". This excerpt shows an update that included two fields:

```json
{
  "type": "ccr_agent_updated",
  "agent_id": "cagt_01HX...",
  "updated_fields": ["display_name", "system_prompt_addendum"]
}
```